Customer call prep can be forgotten when it depends on remembering to type a slash command. Anthropic sales leader Travis Bryant says he stopped forgetting his prep once it began running by itself. For that reason he ranks the automatic triggering above the skill that builds his call briefs, and he names the scheduler in Claude Cowork as the bigger unlock of the two.